**Was Anthropic's Opus-and-Haiku subagent coding test built on a homemade orchestration layer, or on something I can use myself?**

It used the multiagent orchestration built into Claude Managed Agents, specifically the `multiagent_20261001` type. The setup had one predefined agent acting as the subagent, and both inline agents and dynamic workflows were turned off, so the results describe that configuration. Claude Opus 5.5 was the orchestrator and Claude Haiku 5.5 the subagent in the configurations that delegated. The runs took place October 21 to 23, 2026. There were 134 repository coding tasks, and each one received five attempts in each of three runs. Grading was pass or fail, decided by tests hidden from the agent.